**The two jobs of `outputConfig(Class<T>)`**

`outputConfig(Class<T>)` is the Claude Java SDK builder method that takes the class describing a structured outputs response, meaning a reply that follows a JSON schema. The SDK derives the schema from that class automatically, aligned with the subset of JSON Schema that structured outputs supports. The method also runs a validation check on the derived schema.

```java
static class BookList {
    public List<String> books;
}

StructuredMessageCreateParams<BookList> createParams = MessageCreateParams.builder()
    .model(Model.CLAUDE_OPUS_5_6)
    .maxTokens(2048)
    .outputConfig(BookList.class)
    .addUserMessage("List some famous late twentieth century novels.")
    .build();
```